**Moving a reference document behind a tool or skill (Claude API)**

Putting a large reference document behind a tool or skill takes it out of every Claude API prompt and lets the model retrieve individual sections on demand. Two situations argue against the move. In the first, most calls consult most of the document anyway, and a document that sits in the cached prefix (the opening part of the prompt reused through prompt caching) is cheap. In the second, the project's eval shows misses on cases that hinge on rules the model now has to go looking for.